**CDN visibility with MCP tunnels: yes or no?**

Claude Enterprise. One colleague says Anthropic's CDN sees everything, another says nothing.

**Answer:** Each is right about a different hop. From a member's app to Anthropic, data moves through Anthropic's content delivery network (CDN) like any other Claude request or response. There the CDN can read tool arguments and tool results. It can also read credentials you send to Anthropic, for example a token for your MCP server or an OAuth client secret.

From Anthropic to your proxy, the tunnel's TLS session applies. A CDN that merely forwards or logs that traffic can't read the requests or the credentials inside them. That second guarantee assumes a CDN that only forwards or logs; a compromised one is a separate impersonation threat.